**Q: We're rolling out skills across our company. Is there an API that tells me which ones people actually use?**

Yes. The Claude API has a beta endpoint called Get Skill Usage, `GET /v1/organizations/analytics/skills`, which returns usage metrics for each skill in your organization. Results come back sorted by skill name, and longer result sets are paged with a cursor.

Two conditions apply. Your organization must be on a Claude Enterprise plan, and the API key making the call must have the `read:analytics` scope. A request for one day of usage looks like this:

```
GET /v1/organizations/analytics/skills?date=2026-03-02
```